`Local sessions are not available.` is a 404 message from the Claude Compliance API, where local sessions are those that run on users' machines. Every local session call returns it, the list included, while the endpoints are unavailable to your parent organization. The response does not depend on the session ID and can be temporary, so keep any session IDs you have queued.